**Q: Can I tell whether a skill was used in Excel versus Word?**

Yes. The Claude API's Get Skill Usage endpoint (`GET /v1/organizations/analytics/skills`, Claude Enterprise plan, `read:analytics` scope) puts an `office_metrics` object in each row, with four sub-objects:

```json
{
  "office_metrics": {
    "excel": { "distinct_session_skill_used_count": 0 },
    "outlook": { "distinct_session_skill_used_count": 0 },
    "powerpoint": { "distinct_session_skill_used_count": 0 },
    "word": { "distinct_session_skill_used_count": 0 }
  }
}
```

Each `distinct_session_skill_used_count` is the number of distinct Office Agent sessions in that product where the skill was used. Only explicit activation counts, by the model or by the user through the skill's slash command; merely installed or preloaded skills don't count. The figure is approximate (typical error <2%) in date-range mode, and it is null on aggregated rows where a distinct count cannot be computed.